Yoruba is the lowest-scoring language, relative to English, for all four models in Claude's zero-shot Global-MMLU table. It reaches 98.5% of the English score on Claude Fable 5.2, 97.2% on Claude Opus 5.6, 95.0% on Claude Sonnet 5.6 and 87.0% on Claude Haiku 5.5. Swahili, on the same models in the same order, scores 99.2%, 98.4%, 97.7% and 94.0%. The percentages serve to compare languages within one model, not to rank the models.